With a demo due on Friday, a junior developer at a real estate agency proposes a shortcut for the virtual tour app: put the secret key inside the mobile app and let the phone create its own credentials, so no backend work is needed.

His reviewer points to the Zoom plugin in Anthropic's knowledge-work-plugins repository (`partner-built/zoom-plugin`). Its security model for the Zoom Meeting SDK React Native wrapper rules out both halves of the shortcut: "Generate tokens server-side only" and "Never ship SDK secret in the app."

The wrapper uses two tokens: the Meeting SDK JWT passed as `jwtToken` to `initSDK` for SDK authorization, and the ZAK token passed as `zoomAccessToken` to `startMeeting` for host start. Under the plugin's rules, token generation happens on a server, and the SDK secret stays out of the shipped app.